The agent that Marek built for a warehouse inventory tool occasionally tries to edit generated files. His workaround is a line in the prompt asking it not to, and he would prefer a check in code that runs before the action happens.

In the TypeScript Claude Agent SDK, a `PreToolUse` hook fits this job. Its `hookSpecificOutput` can set `permissionDecision` to `"allow"`, `"deny"`, `"ask"` or `"defer"`, and `permissionDecisionReason` carries the explanation as a string:

```typescript
return {
  hookSpecificOutput: {
    hookEventName: "PreToolUse",
    permissionDecision: "deny",
    permissionDecisionReason: "Generated files are rebuilt by the pipeline.",
  },
};
```

The same output offers two more fields: `updatedInput`, typed `Record<string, unknown>`, and the string `additionalContext`. All four are optional, and only `hookEventName` is required. The decision sits inside `hookSpecificOutput`, separate from the top-level `decision` field, whose values are `"approve"` and `"block"`.